**Q: I thought n8n's AI Workflow Builder let you steer the workflow piece by piece while it's being generated. Isn't that how it works?**

Not in the version described in the Claude customer case study on n8n. That version presented a completed workflow only at the end. The n8n team was exploring whether building node-by-node or subgraph-by-subgraph might offer a tighter feedback loop during creation, because that mirrors how experienced users actually construct automations. A more incremental approach could let users shape a workflow as it takes form, but the case study describes it as an idea under exploration rather than a shipped feature.